One pass, one request: that is how streams behave in the Claude API C# SDK. Code that prints events in an `await foreach` loop and afterward aggregates the same stream has gone over it twice, so the API receives two requests. The fix is to decide up front. When no events matter, use `.Aggregate()`. When they do, collect them during the single loop with `.CollectAsync(aggregator)`:

```csharp
var aggregator = new MessageContentAggregator();
await foreach (RawMessageStreamEvent streamEvent in client.Messages.CreateStreaming(parameters).CollectAsync(aggregator))
{
    // the only pass
}
Message message = aggregator.Message();
```